Claude Opus 4.5 takes text and images as input and produces text as output. Two dates describe what the model knows. Its reliable knowledge cutoff, meaning the date through which its knowledge is most extensive and reliable, is May 2025. Its training data cutoff is a separate, later date: August 2025.